An operations manager, Gareth, has a long runbook listing about seventy tasks he'd like Claude to do in Slack without interruption. He plans to paste the lot into his workspace's settings.

That won't fit. The relevant Claude Tag feature is the auto mode allow rule, a plain sentence that pre-approves one action so Claude's permission checker doesn't stop it. Each scope, meaning a channel, a workspace, or the **Slack** page for the whole organization, holds up to 50 rules, and each rule can be up to 1,024 characters long.

Gareth should write one sentence per action and place each rule on the scope that needs it. Tasks that concern a single channel go on that channel, where they add to any inherited rules. Narrow placement also limits exposure, because Claude runs an allowed action in every channel its scope covers without anyone approving it in the moment.